A Claude Code user who sees "restricted by your organization's settings" has selected a model that their organization restricts. The message can follow a choice made through `ANTHROPIC_MODEL`, `/model`, `--model` or the model picker, since the limits cover all four. Version 2.1.187 is the release that brought these org-configured model restrictions to those selection routes.